Help on exams and graded papers is often restricted or prohibited even where study tools are permitted, a distinction that most schools draw according to Anthropic's law-student plugin (claude-for-legal repository). The plugin is meant for study tasks such as exam forecasting, IRAC practice, outlining and drilling, and is not meant to generate work for submission. For that reason, users who identify as enrolled students or recent graduates are told once to consult their honor code and their professor's AI policy before any graded use. The instruction to Claude appears in the cold-start-interview skill.